A rep who wants to prepare for upcoming customer calls can have Claude produce one briefing that combines calendar meetings with data from Common Room. That job is handled by the file `commands/weekly-brief.md`, the weekly-brief command of the partner-built Common Room plugin. Anthropic's GitHub repository anthropics/knowledge-work-plugins holds the plugin under `partner-built/common-room`, and the command's opening instruction reads:

```
Generate a weekly prep briefing using Common Room and your calendar.
```